Snow reports change hourly, and a ski resort's concierge bot pastes the latest one into its system prompt. The bot uses Claude Opus 5.5 and Claude Opus 5.6, and the developer wants the same outcome on every request.

Both models have preserved thinking. The Claude API's prefix check fails if `system`, `tools`, or an earlier message changed after Claude produced a thinking block, and the default result depends on the model. Two routes give one result: set `prefix_mismatch_behavior` (beta), or make the integration append-only, which doesn't cause failures. Append-only takes three habits:

1. Return each assistant turn exactly as received, including thinking blocks with empty text.
2. Build `system` and `tools` once per conversation and reuse that copy.
3. Add each update, such as a snow report, as a new final message and leave it there.

Nothing may rewrite requests on the way, and MCP connector users must also pin each server's tool list.